**External MCP on a HIPAA-ready Claude API organization**

External MCP is available to use on a HIPAA-ready Claude API organization, but it comes with a warning. Sending data to third parties through External MCP is not covered under Anthropic's Business Associate Agreement (BAA). Responsibility sits with the administrators who enable the feature: they must ensure that their workforce uses it in compliance with applicable legal obligations. Being able to use External MCP therefore does not mean that its third-party data flows have BAA coverage.